On a Linux machine, clicking a Claude Code deep link (a URL starting with `claude-cli://` that opens a new terminal session) may launch an emulator other than your usual one. The handler picks a terminal by checking one environment variable before falling back to `x-terminal-emulator` and then to common emulators. That variable is `$TERMINAL`, and giving it your preferred emulator's command name makes links open in that program.